**What happens to a Claude Tag request that none of my domain entries match? Denied by default?**

Usually it isn't a fixed deny. When no domain entry (host allow or block rule) and no credential matches, Agent Proxy, Claude Tag's network layer, applies the network access setting of the channel's environment, meaning the sandbox where Claude works.

One case differs. If an entry names the host but allows just some methods or paths, Agent Proxy refuses requests to that host that fall outside the entry. Limited methods are the default: an allow entry for `status.example.com` covers `GET`, `HEAD`, and `OPTIONS`, so a `POST` to that host that nothing else matches is refused. Entries are managed through the Claude Tag API, a beta for Claude Enterprise organizations only.